**I've managed Telegram channels for years, and album posts are where things go wrong: images out of sequence, vague captions. I assume Telegram Posts Skills - Automations.app addresses ordering and captions for media?**

It does, in the telegram-media-post-brief skill. This skill prepares briefs for Telegram posts built around an image, a document, a media album or an attachment. Clear captions and asset order, the two problems you mention, are both part of what the brief covers. The Claude marketplace listing for the plugin names three more elements: accessible context, rights, and safe attachment handling. What the skill prepares is a brief for the media post, setting out those points.